Fatima leads a platform team and keeps a shared note where colleagues write down who invited whom to their Anthropic organization. People forget to update it, so she wants a script that reads this from the invitation record itself.

The Claude API's Get Invite endpoint, `GET /v1/organizations/invites/{invite_id}`, retrieves an invite by ID, and its example response includes a `created_by` field. That field is an object rather than a plain string. It has `"type": "user_actor"` and a `user_id`:

```json
{
  "created_by": {
    "type": "user_actor",
    "user_id": "user_01WxYzAbCdEfGhJkMnPqRsTu"
  }
}
```

The excerpt shows only that part of the response. Fatima's script reads the nested `user_id` inside `created_by` and stores it beside the invite's ID. The example object holds an identifier and a type, with no name in it.